# Sensitivity matrix versus scenario table in the initiating-coverage report

Two tables in Task 5 (Report Assembly) of the initiating-coverage skill show how results vary under different assumptions. The skill, which ships in the equity-research plugin of Anthropic's `anthropics/financial-services` repository, has Claude extract both from the financial model workbook, but they differ in origin and layout.

| | DCF Sensitivity Matrix | Scenario Comparison table |
|---|---|---|
| Tab | `Sensitivity Analysis` | `Scenarios` |
| Tab comes from | Task 3 | Task 2 |
| Row headers | WACC values | Metrics such as Revenue, EBITDA and margins |
| Column headers | Terminal growth rates | Bull, Base, Bear |

DCF stands for discounted cash flow, and WACC for weighted average cost of capital.

The matrix has a companion table, DCF Assumptions. Claude builds it from the `DCF` tab by taking columns A-C (Assumption, Value, Source) for the first 20 rows.

The three scenario columns match the three cases of a written section, Scenario Analysis, which the skill marks as critical. No case may go without specific quantified parameters. For the bull case, Claude adds catalysts, a probability and a valuation. The base case is presented as the most likely outcome and is given a rationale, while the bear case sets out downside triggers and parameters. Scenario Analysis also includes a comparison table and analysis.

Beyond these tables, the skill lists seven other supporting ones to extract: a cash flow statement, balance sheet highlights, a key metrics dashboard, a margin bridge, a working capital schedule, a TAM (total addressable market) sizing table and a market share table.